**Q: Does the plugin-dev Build Verification hook run `npm run build` itself after each edit? That's how I read the name.**

It doesn't. In "Common Hook Patterns", a Claude Code hook reference in Anthropic's plugin-dev plugin, Build Verification is a prompt-based hook on the `Stop` event with matcher `"*"`, so it carries instructions and no build command. The prompt says to check whether code was modified and, if the Write/Edit tools were used, to verify that the project was built (npm run build, cargo build, etc.). If it was not built, the instruction is to block and request a build. The aim is catching build errors before committing or stopping work.

```json
{
  "Stop": [
    {
      "matcher": "*",
      "hooks": [
        {
          "type": "prompt",
          "prompt": "Check if code was modified. If Write/Edit tools were used, verify the project was built (npm run build, cargo build, etc). If not built, block and request build."
        }
      ]
    }
  ]
}
```